In auto mode, Claude Code's classifier blocks requests for a host's own credentials as long as it hasn't been told which identity the task runs under. Its starting assumption is a normal developer machine or CI runner with open internet access. For a container, VM, or pod with an egress allow-list or off-limits neighbors, describe the allowed hosts, whether the cloud metadata endpoint should be reachable, and the cloud project, cluster, or registry in use along with that identity. These details go in the Host containment entry of `autoMode.environment`, available from Claude Code v2.1.257.